`status`, `data`, `errors` and `metadata` are the four top-level fields of an example schema for an API-ready response generated with Claude's structured outputs, the feature that makes a reply follow a JSON schema. In this Python (Pydantic) version, `status` is a string, `data` is a nested `Payload` object holding `message`, `errors` is an optional list of error objects, and `metadata` is a nested `Metadata` object holding `request_id`.

```python
from pydantic import BaseModel


class Payload(BaseModel):
    message: str


class APIError(BaseModel):
    code: str
    detail: str


class Metadata(BaseModel):
    request_id: str


class APIResponse(BaseModel):
    status: str
    data: Payload
    errors: list[APIError] | None = None
    metadata: Metadata
```